The Claude Tag instructions in one Slack workspace include a paragraph that the workspace's admin, Olu, never wrote. He wants to trace where it and the other values come from.

The `sources` object answers that. It appears on every workspace returned by the Claude API's beta endpoint `GET /v1/organizations/claude_tag/slack_workspaces`, and it names the settings level behind each value in `settings`. Five members, `enabled`, `environment_id`, `guest_policy`, `model` and `reply_mode`, each hold a single source or null. `instructions` is different: it is an array listing every level that contributes text, broadest first, in the order the text is joined, and it is empty when no level contributes. Olu sends `include_inherited=true` so that the organization's Slack defaults are taken into account, then reads `sources.instructions` from first to last.